An AI assistant working on crypto transactions and rules in a tax account needs named tools to call. For transactions, one connector offers `add_manual_transaction`, `edit_transaction`, `bulk_edit_transactions`, `inspect_transaction`, `get_transaction_merge_plan` and `get_filter_options`. For rules, it offers `create_rule` and `list_summ_rules`. All eight appear in the Claude marketplace listing for Summ, the connector to the crypto tax service of that name.